Greater transparency with customers about how AI is controlled, easy use of data by engineers, and the ability to reuse existing AWS playbooks are benefits that Thomson Reuters CTO Joel Hron attributes to deploying Claude in Amazon Bedrock. In Anthropic's case study he also said, "We're a very close partner of AWS as well, so leveraging that partnership has been a helpful synergy for us."